Claude Opus 4.8, with the model ID `claude-opus-4-8`, launched on May 28, 2026. Its context window is 1M tokens by default on the Claude API, Amazon Bedrock, Google Cloud, and Microsoft Foundry, and it can produce up to 128k output tokens. The set of tools and platform features matches Claude Opus 4.7. Task budgets, the advisor tool, and computer use all support Claude Opus 4.8, and it accepts high-resolution image input of up to 2,576 pixels on the long edge.